**Designing a web app that routes Claude calls through a back end**

In some organizations, a web application's front end can't be the component that talks to the Claude API. The organization's own back end must send the requests, because the API rejects cross-origin (CORS) requests that come straight from a browser. The restriction applies to organizations that have a zero data retention arrangement with Anthropic, specifically Legacy ZDR.